**A pytest project that wants an eval**

Consider a Claude application whose repository is already organized around pytest. Its eval can simply be a pytest suite: the directory layout stays, the inputs need no prescribed schema, and no eval framework has to be installed. The builder reads how the code is structured and fits the eval into it. Demanding any of those changes from the project's owner would be mandating a format, one of the ways eval-building goes wrong.